**How to Create a Skill in a Claude Chat**

These steps follow an exercise in Claude Academy's AI Fluency for Scientists (beta) course. A skill here means written instructions that Claude opens when a job matches them. You can make one in two ways: describe what you want upfront, or do the work first and then ask Claude to turn what you did into a skill. This procedure takes the upfront route, and every prompt goes in the same chat.

**1. Scope it before anything is written.** A sentence or two of description is enough.

```
I want to make a skill. Here is what I want it to do: [the skill you want]

Help me scope it, so that it is useful, a good use of what you can do, and verifiable. Don't make the skill yet.
```

Treat the reply as advice. You know your work better than Claude does, so push back wherever you disagree.

**2. Ask for the instructions and read them.**

```
Now write the skill. Show me the markdown instructions before you save it.
```

Remove whatever is confusing or unnecessary.

**3. Save it.** Tell Claude to save the skill, and choose a name you will remember. If Claude can't save skills for you, ask it for a step-by-step guide.

**4. Add a trigger if you want one.** This step is optional. A trigger is a slash command or a short phrase that runs the skill whenever you want it.

```
Give this skill a short trigger, such as a slash command or a phrase, so that I can run it whenever I want. Tell me exactly what to type.
```